**The portal is flagging two of my tools for missing annotations. Where in the form do I type those in?**

You fix them on your MCP server. In the Tools step of the Claude Connectors Directory developer portal, your tools, prompts, and resources sync automatically from the server you connected. The portal groups them by whether their annotations declare them read-only or write, and flags any tool that lacks a title or annotations.

Every tool needs a `title` and the applicable annotation, either `readOnlyHint` or `destructiveHint`. Add whatever is missing to those two tools on the server before you submit.